Anthropic's aia-generation skill, which produces AI impact assessments in the ai-governance-legal plugin of the claude-for-legal repository, marks "Vendor risk" as a bad risk entry and gives its flaw in one word: "Circular." The illustrative better version points to a concrete contract problem. In that example, a vendor's terms permit training on API inputs by default, so customer support messages may be used to train the model unless the opt-out is confirmed in the agreement.